If Claude Desktop on Windows can't write a file under the user's `%TEMP%` folder, the SSH sign-in helper, which displays the OpenSSH client's prompts for an SSH remote session, can be reported as not working. The remedy is another attempt by the user. This cause is recognizable in the details of the card "Claude's SSH sign-in helper isn't working on this computer", where the `What failed:` line reads `its token file could not be written`.